**Blocking a Claude Code tool call from a hook script**

To stop a tool call before it runs, a Claude Code hook script writes a message to stderr and exits with code 2. The details of the call arrive as JSON via stdin. In the script below, unreadable input is blocked, a missing command becomes an empty string and isn't blocked, and only the listed SQL keywords are caught. It is registered under the `PreToolUse` event.

```bash
#!/bin/bash
# ./scripts/validate-readonly-query.sh
INPUT=$(cat)
COMMAND=$(echo "$INPUT" | jq -er '.tool_input.command // ""') || { echo "Blocked: can't read hook input" >&2; exit 2; }
if echo "$COMMAND" | grep -iE '\b(INSERT|UPDATE|DELETE|DROP|CREATE|ALTER|TRUNCATE)\b' > /dev/null; then
  echo "Blocked: Only SELECT queries are allowed" >&2
  exit 2
fi
exit 0
```